Before anything goes to her steering committee, a clinical project manager wants to read the draft of a study plan herself. She is wary of a tool that would run straight through to a finished document. The Full Protocol mode of the clinical-trial-protocol skill in Anthropic's anthropics/healthcare GitHub repository builds in that checkpoint. After she selects "Full Protocol" from the main menu, the skill guides her through Steps 0-5 sequentially: initializing the intervention, researching similar protocols, writing sections 1-6, writing sections 7-8, writing sections 9-12, and generating the protocol file. It pauses after Step 4 so that she can review the draft protocol, and it generates the final protocol document when she is ready. The README describes the result as a preliminary protocol that requires professional consultation.